# Worked example: detaching an EFS bucket with the Admin API in Python

An organization uses Enterprise Frontier Safeguards (EFS, in beta) with customer-owned storage, so its workspace sends Sealed Safety Data to a Google Cloud bucket that the organization owns. The team wants to detach the bucket by script, using the Python SDK:

```python
client = anthropic.Anthropic()

workspace = client.beta.organization.workspaces.update(
    "wrkspc_01AbCdEfGhJkLmNpQrStUvWx",
    inference_data_privacy={
        "safeguards_storage": {"type": "internal"},
        "human_review": {"type": "enabled"},
    },
    betas=["efs-2026-10-01"],
)

privacy = workspace.inference_data_privacy
if privacy and privacy.safeguards_storage:
    print(f"safeguards_storage: {privacy.safeguards_storage.type}")
```

The `safeguards_storage` value of type `internal` takes the workspace out of EFS. After the change takes effect, new Sealed Safety Data lands in Anthropic-managed storage, except when the workspace returns to Legacy Zero Data Retention (Legacy ZDR).

The `human_review` value of type `enabled` is there for a practical reason: Anthropic can refuse a detach that would leave Anthropic Human Review off.

This request changes one storage field. A workspace has a second one, `transcripts_storage`, and every field that names the bucket must become `internal`. If `transcripts_storage` points at the bucket too, add it to the same request. Once both fields are `internal`, the workspace stops sending Transcripts and Safety Case files to the bucket.

The team runs the update for each workspace on the bucket. When the last one is detached, the External Storage, which is Anthropic's record of the bucket, reports the status `draining`. That status can appear early, so the team still lists the bucket's `slab/` folder to see that writes have ended.